**iOS Simulator controls (Code in Claude Desktop)**

The iOS Simulator gained three kinds of Claude-driven control in Claude Desktop v3.6556.1 (2026-10-22), under Code. The release gave Claude the ability to press keys such as Return, Delete and the arrows. It also let Claude rotate the simulator, and show or hide the simulator's on-screen keyboard.